Suppose a prompting tip from Anthropic mentions one Claude model by name, and your application runs on a different one. Run the tip through your own evaluations before adopting it, because the naming signals that it was measured on that particular model. Tips that name no model carry no such condition and hold for current Claude models, among them Claude Haiku 4.5 and Claude 4.6 and later. This scoping rule governs the general techniques in Anthropic's "Prompting best practices".